**`allowedEgressHosts` in Claude Desktop on 3P**

`allowedEgressHosts` ("Allowed egress hosts") is an array of objects in the managed configuration of Claude Desktop on 3P (third-party deployments), available since 1.2581.0. It lists the hosts that chats, tasks and Code's sandbox may reach. An empty list allows none, and leaving it unset usually allows none. Web search, models, MCP servers and EDR are not covered, and a plugin's command-line tools can still reach hosts that the plugin lists. Before version 19.28495.0 the key is named `coworkEgressAllowedHosts`, and later versions read both names.